Three Workspaces belong to a game studio's tools team, and its lead developer wants Terraform to look up those three and ignore the rest of the organization. He already has their IDs in a variable.

The `ids` argument of the `anthropic_beta_workspaces` data source, in the public beta Anthropic Terraform provider, does this. It takes a list of strings and returns only the Workspaces with those IDs, at most 100 of them:

```hcl
data "anthropic_beta_workspaces" "tools" {
  ids              = var.workspace_ids
  include_archived = true
}
```

Fewer results can come back than he asked for. The `include_archived` and `include_default` settings still apply when `ids` is set, so they continue to decide whether archived Workspaces and the default Workspace appear. IDs of Workspaces that the caller can't list are left out. An empty list matches nothing, so an empty variable yields no Workspaces.